**Our bioinformatics pipelines are split between Nextflow and Python. My understanding is that the Latch connection for Claude handles both languages. Correct?**

Yes, both are covered. The LatchBio listing in the Claude marketplace describes the Latch MCP, which connects Latch to Claude, and it states: "Run serverless bioinformatics pipelines written in Nextflow or Python without leaving Claude." Nextflow and Python are the two languages named there, so your mix matches what the listing describes. Two other details in that sentence are relevant to you. The pipelines are described as serverless, and they are run from inside Claude. The same listing adds that you can monitor workflow executions through the Latch MCP, as well as browse data.